App Attest apps on iOS and macOS were given access to more models on January 5, 2027, when they became able to call Claude Opus 5.6 and Claude Fable models. Both come with a condition: these models require 30-day data retention. A developer whose app uses one of them should check the app's App Store privacy details.